**How to get a better-grounded answer from Claude in Cowork, Chat or Claude Code**

Wrong information from a language model such as Claude usually traces back to context that was missing, incorrect or of low quality. The steps below address that cause while keeping token use in view.

1. **Supply what training cannot.** If Claude cannot answer the question from training alone, put the relevant material into the message. Added context can make the task noticeably easier for the model.

2. **Check what was supplied.** Incorrect or low-quality context is a cause of errors just as missing context is, so review the material before sending it.

3. **Let Claude gather more.** On every turn, Claude decides whether to answer from its built-in knowledge and the context it already has, or to reach for more first, for instance with a search tool. What it collects this way is called agentic context.

4. **Set the effort level to suit the task.** Cowork, Chat and Claude Code all offer an effort setting, and it partly governs how readily Claude reaches for more context.
   - Higher effort makes Claude more likely to search, read and check before answering. The usual result is a better answer and a bigger context window.
   - Lower effort makes Claude more likely to answer directly.

5. **Watch the length of the session.** The context window is the limited space that holds the conversation, and every turn re-sends all of it. Be intentional about when to begin a new session, particularly after turns in which Claude gathered a lot of material.

Effort changes likelihood rather than guaranteeing a behavior, so a higher setting does not mean Claude searches on every turn.